Priya runs a small online ceramics shop and orders glazes and packing material from many suppliers. She has Anthropic's email-agent demo (from the claude-agent-sdk-demos repository) running locally and wants a working starting point for handling delivery emails instead of a blank file.

The demo's listener-creator skill, which guides Claude in writing listeners (TypeScript files that react to email events), points to four template files for common patterns:

- `templates/ai-classifier.ts`: AI-powered email classification, marked as the recommended one
- `templates/urgent-watcher.ts`: AI-based urgent email detection
- `templates/auto-archive.ts`: automatically archives newsletters
- `templates/package-tracker.ts`: package tracking with status extraction

For her shipments, `templates/package-tracker.ts` is the match. If she later wants supplier newsletters cleared out of the inbox, `templates/auto-archive.ts` covers that, and `templates/ai-classifier.ts` is the recommended template for general classification.